Tax season is near, and a bookkeeping-assistant company wants its customer-facing workspace protected from a busy internal testing workspace. The developer plans a preflight script that checks the organization's limits, caps the testing workspace, and prints which network addresses are allowed.

A Console Admin API key, the stored secret that manages the Claude Console organization it was created in, covers all three jobs. With it, the script can call the Rate Limits API to read the organization's rate limits and to set workspace limits.

The same key can read the IP allowlist. Those endpoints are in beta, which is worth a comment in the script. No extra permissions are selected for any of this, since a Console Admin API key has no scopes to choose.